**A colleague says the text editor tool qualifies for zero data retention no matter which Claude model we pick. True?**

Only partly. The text editor tool (`str_replace_based_edit_tool`) is eligible for zero data retention, abbreviated ZDR. It is a client-side tool run in your environment: Claude asks for a file operation in a `tool_use` block, and your application carries it out and returns the result. Your colleague has dropped the exception, though. Restrictions apply to Covered Models, so the tool's eligibility is not a blanket statement about every model that supports it. Find out whether the model you plan to use is a Covered Model before assuming the eligibility holds without restriction.